**Troubleshooting: 400 error from `cache_control` with Claude Fable 5.2 or Claude Mythos 5.2 on Amazon Bedrock**

*Symptom.* A request to Claude Fable 5.2 or Claude Mythos 5.2 through Amazon Bedrock fails with a 400 error. The request sets `cache_control` at its top level, which is how automatic prompt caching is requested.

*Cause.* Bedrock serves these two models on a single endpoint, `bedrock-runtime`. On that endpoint a top-level `cache_control` field returns a 400. Automatic prompt caching is listed as generally available for Bedrock as a whole, which makes the error surprising, but the `bedrock-runtime` exception applies to every request for these models because they have no other Bedrock endpoint.

*Fix.* Remove the top-level `cache_control` field and use explicit cache breakpoints instead.

*Why the general Bedrock listing misled you.* Bedrock's overall feature availability does not settle what Claude Fable 5.2 and Claude Mythos 5.2 support. The deciding information is the list of features that `bedrock-runtime` lacks, so review that list for everything else the request uses.

*Other models on the same endpoint.* Claude Opus 5.6 and Claude Sonnet 5.6 are also served on Bedrock through `bedrock-runtime` only, unless the docs add Mantle. Their Bedrock requests go to the endpoint that rejects top-level `cache_control`, and the endpoint's other limitations need checking for them too.

*A related step to verify.* If your code counts tokens before sending a prompt, note that token counting for Claude Fable 5.2 and Claude Mythos 5.2 on Bedrock is unconfirmed. That label means nobody had verified support in either direction, so it is neither a promise nor a stated absence.